While moving a patent-search assistant from Claude Opus 5.5 to Claude Fable 5.2, a developer wonders whether nudging the idle session every few minutes, so the loaded documents stay stored, is worth the money.

The answer depends on the price of a cache read in Claude prompt caching (reusing a stored prompt prefix), which differs by model:

| Models | Cache read, relative to base input price |
|---|---|
| Claude Fable 5.2, Claude Fable 5.1, Claude Mythos 5.2, Claude Mythos 5.1 | 0.025× |
| Claude Opus 5.6, Claude Opus 5.5, Claude Sonnet 5.6, Claude Sonnet 5.5 | 0.05× |
| Other models | 0.1× |

On the four Fable and Mythos models a read is nearly free, and a miss is much more expensive relative to a hit. A keep-alive, which repeats the previous request with `max_tokens: 0` and bills only a read, therefore pays off there. Across 5-60 minute gaps it usually beats the 1-hour TTL, unless pauses regularly approach an hour.